**Our S3 bucket isn't in `us-east-2`. Does the advice about that region still apply to us?** *I'm trying to see who assumes the roles from our EFS setup.*

It applies wherever the bucket lives. For an Amazon S3 bucket used with Enterprise Frontier Safeguards (EFS), a Claude Platform beta, open **Event history** in AWS CloudTrail in `us-east-2`, even if the bucket is in another region.

There, review the `AssumeRole` calls into the IAM roles that your setup created. Each one should come from the Anthropic AWS account that your setup file named. Setup files from the Claude Console name account `804820989669`. If a call comes from some other caller, contact your Anthropic account team. Logging reads, writes, and deletes of objects is a separate step.